The hillclimb builder's `report.html` keeps its role as the deliverable even when other pages exist, and the `build-eval` grading sign-off is also done on `report.html`. A hand-written page is appropriate only where a guide calls for one or the user asks for something `report.html` does not show. With the lite report, examples include a chart, the diff on the page, or a dashboard. Such a page covers what was requested and links to `report.html` for the rest. If the user already has a viewer they like, that viewer is used instead.